While reviewing a junior colleague's Zoom login for a language school's booking portal, a senior developer finds that the anti-forgery value is the current time, saved in a browser cookie and never cleared.

The Zoom plugin's OAuth best practices (partner-built, in Anthropic's knowledge-work-plugins repository) rule out all three choices for the `state` parameter, the value that defends against CSRF (Cross-Site Request Forgery). It should be cryptographically random, not a timestamp or sequential ID; the guide notes that an attacker can predict `Date.now().toString()`. It should be stored server-side in the session, not in client-side cookies. And it should be deleted after verification so it is used only once, because a value left in the session can be reused.

```javascript
const state = crypto.randomBytes(16).toString('hex');
req.session.oauthState = state;

// in the callback
if (state === req.session.oauthState) {
  delete req.session.oauthState; // One-time use
}
```